**Q: Can someone give me a checklist for converting working Claude API image code in Python so it handles PDFs?**

There are four changes:

1. The file extension goes from `.png` to `.pdf`.
2. The content block's `"type"` goes from `"image"` to `"document"`.
3. The `"media_type"` goes from `"image/png"` to `"application/pdf"`.
4. The variable name goes from `image_bytes` to `file_bytes`. This one is for clarity only.

After the edits, the file reading and the content block (assigned here to a variable) look like this:

```python
import base64

with open("earth.pdf", "rb") as f:
    file_bytes = base64.standard_b64encode(f.read()).decode("utf-8")

pdf_block = {
    "type": "document",
    "source": {
        "type": "base64",
        "media_type": "application/pdf",
        "data": file_bytes,
    },
}
```